A lender reviewing a manufacturer's projections wants to see how heavily it has borrowed and whether earnings cover its interest. The credit metrics in `formulas.md`, the formula reference of the 3-statement-model skill in the model-builder plugin of Anthropic's anthropics/financial-services repository, give each measure:

```
Total Debt            = Current Portion of Debt + Long-Term Debt
Net Debt              = Total Debt - Cash
Total Debt / EBITDA   = Total Debt / EBITDA (from IS)
Net Debt / EBITDA     = Net Debt / EBITDA (from IS)
Interest Coverage     = EBITDA / Interest Expense (from IS)
Net Int Exp % Debt    = Net Interest Expense / Long-Term Debt
Debt / Total Cap      = Total Debt / (Total Debt + Total Equity)
Debt / Equity         = Total Debt / Total Equity
```

IS means the income statement. Two details are worth checking: Interest Coverage uses EBITDA in the numerator, and Net Interest Expense % Debt divides by Long-Term Debt alone rather than Total Debt. With a current portion of 50, long-term debt of 250, cash of 100 and EBITDA of 100, Total Debt is 300, Net Debt is 200 and Net Debt / EBITDA is 2.0.